Dmitri runs an internal service on the Agent SDK with a spending cap, and a teammate's Claude Code mod is loaded in each session. The mod's calls start failing with `the run is past its --max-budget-usd limit`. The teammate adds a retry after each new user prompt, and it fails identically every time.

The retry can't work. In a `claude -p` run or an Agent SDK session, this limit applies to the run's total cost so far. That total keeps adding up when the run takes another prompt, so a repeated call gets the same reason. The turn limit behaves differently, because its count resets on a new prompt from the user or the SDK application.

There are two ways out. Dmitri can raise the Agent SDK's spend limit, or, for command-line runs, start `claude -p` with a higher `--max-budget-usd`. If neither is possible, the mod should stop making the refused call.